Eight yes votes, with none against and none absent, were cast by the Model Context Protocol Core Maintainers in a Discord poll on making pull requests the canonical workflow for MCP proposals (SEPs). The change was described as raising no new security considerations apart from the usual code review of pull requests. The proposal approved by that unanimous result was SEP-1850, a process proposal created 2025-11-20 that is now Final and does not track later changes to the protocol.